curl is the first testing tool for Claude connector file transfers (the experimental `io.modelcontextprotocol/files` MCP extension): the developer tests the MCP server alone, then moves to Claude Code. The test of an upload's first call is a `tools/call` request to the server's own address, with the developer's token, and the expected reply is an upload request. The tool's name goes in both the `Mcp-Name` header and `params`.

```bash
curl --include 'https://mcp.example.com/mcp' \
  --header 'Authorization: Bearer TOKEN' \
  --header 'Content-Type: application/json' \
  --header 'Accept: application/json, text/event-stream' \
  --header 'MCP-Protocol-Version: 2026-07-28' \
  --header 'Mcp-Method: tools/call' \
  --header 'Mcp-Name: save_to_folder' \
  --data '{"jsonrpc": "2.0", "id": 1, "method": "tools/call", "params": {
    "name": "save_to_folder",
    "arguments": {"folderId": "fld_8c1a", "file": {
      "id": "file-1", "name": "Q3 report.pdf",
      "mimeType": "application/pdf", "size": 41204133}},
    "_meta": {
      "io.modelcontextprotocol/protocolVersion": "2026-07-28",
      "io.modelcontextprotocol/clientInfo": {"name": "test", "version": "1"},
      "io.modelcontextprotocol/clientCapabilities": {"extensions": {
        "io.modelcontextprotocol/files": {"upload": {}, "download": {}}}}}}}'
```